Consider an organization that logs 2,000 hours of sandboxed code runs in one month without using web search or web fetch. The first 1,550 hours cost nothing, and the remaining 450 hours are charged at $0.05 each, which comes to $22.50. Had that code been run together with the web search or web fetch tools, it would have been free. This is the pricing of the code execution tool in the Claude API.